A maintainer has just fixed how one table's columns are described, and he wants to see the corrected table without downloading and unpacking everything again. The files from the earlier run are still cached on his machine.

The fraud-detection skill in Anthropic's anthropics/healthcare repository has a flag for this case. Passing `--ingest-only` to `fetch-reference.js`, the script that loads reference data into `reference.duckdb`, skips the fetch and unzip steps. It re-runs preprocess (the step that turns a non-CSV file into a clean CSV) and ingest (the step that reads a CSV into a DuckDB table) over the already-cached files.

The flag is meant for when a `read_csv` option or a column spec changes, which matches his fix. Because it fetches nothing, it works on files that a previous run has already cached.